**Q: I'm new to tool use with the Claude API. I pass my tools in the request, and I also wrote a section in the system prompt listing each tool and what it does, so Claude knows about them. Is that good practice?**

Delete that section. The tool schemas you pass in `tools` already render into the request, so Claude has the definitions without any help from the `system` text. A prose recap restates the same information and only inflates the prompt prefix, which adds input tokens. Apply the edit to new conversations where you can. Changing `system` for a conversation already in flight restarts its prompt cache, and on models that run the preserved-thinking check it invalidates the thinking blocks in that conversation's history.